**Q: We already have a commitment with Anthropic. If we link billing in Runlayer, does that commitment cover everything, Runlayer's own fees included?**

No. Under Runlayer's linked billing, which is in beta, an existing Anthropic commitment can be used for the Claude usage in Runlayer, and pay as you go is the other option. Two limits apply. Some credits can't be used, so not every credit will count toward that usage. And any subscription that Runlayer charges is billed separately rather than through Anthropic's bill for Claude usage. Linking is available when Anthropic bills the customer's Claude Platform organization directly; Anthropic then bills the Claude usage in Runlayer, the Claude-powered AI security and enablement platform.